During a design review for a library catalog assistant, someone suggests dropping the existing safeguards now that Claude looks over the agents' sessions each day. The developer who built the assistant wonders whether the pieces really overlap.

They do different jobs on a self-hosted Claude Managed Agents server, and risk detection can be used together with the others:

* **Permission policies** decide each tool call before it runs.
* **Credential vaults** keep credentials out of the agent's prompt and sandbox.
* The **egress gateway** limits the hosts that sandboxes can reach.

Risk detection reviews what an agent did in its sessions and reports risky behavior, including actions that a permission policy allowed. Its reviews run on Claude Haiku 5.5, which can miss risky behavior, so the developer has good reason to keep all three controls running alongside it.